The Claude Code web interface (Claude Code on the web, now called cloud sessions) complements an existing Claude Code workflow, according to Anthropic. The company lists three kinds of work for which running tasks in the cloud is especially effective. The first is answering questions about how projects work and how repositories are mapped. The second is bugfixes and routine, well-defined tasks. The third is backend changes, where Claude Code can use test-driven development to verify changes.